The zoom-meeting-sdk-windows skill belongs to the partner-built Zoom plugin in the GitHub repository anthropics/knowledge-work-plugins. It documents the Zoom Meeting SDK for Windows, a native C++ SDK for embedding Zoom meetings in Windows desktop applications. Its stated key insight is a 3-step pattern: first get the controller, then implement the event listener, and finally register and use it. According to the skill, a developer who has learned these three steps can implement any of the SDK's 35+ features. The pattern is explained in `concepts/sdk-architecture-pattern.md`.